A software engineer at a clinic is asked whether an app could be given permission to read and edit the notes clinicians keep in Zoom, and which API calls would come with that.

Zoom's classic OAuth scopes, the named permissions an app holds, include a category called Integration Healthcare. The Zoom plugin for Claude records it in its classic scopes reference in the `anthropics/knowledge-work-plugins` repository, with two entries: `clinical_note:read:admin`, described as "Read Clinical Notes", and `clinical_note:update:admin`, described as "Update Clinical Notes". Reading and updating are thus separate scopes.

The second half of his question stays open. Neighboring entries, such as the Mail and IM Group scopes, each come with a list of associated APIs, but the plugin's reference lists no associated APIs for either clinical note scope. It gives him the scope names and descriptions only.